Who signed this release, and how does the tool know whom to expect? A developer at a textbook publisher hits that question while writing a verification job for the company's MCP tunnel in Claude Enterprise.

Both cosign checks, `cosign verify` and `cosign verify-attestation --type slsaprovenance1`, take the same two flags. One gives a regular expression for the signing identity, and the other gives the OIDC issuer. Here they are applied to the Helm chart, with cosign 3 or later:

```bash
cosign verify \
  --certificate-identity-regexp '^https://github\.com/anthropics/(mcp-gateway|tunnel)/\.github/workflows/publish\.yml@refs/heads/main$' \
  --certificate-oidc-issuer https://token.actions.githubusercontent.com \
  us-docker.pkg.dev/anthropic-public-registry/charts/tunnel@<chart-digest>
```

Pass the identical flags when checking the `tunnel-gateway` and `tunnel-client` images. The identity pattern may not stay the same forever. Should the signing identity change, look up the replacement value for `--certificate-identity-regexp` on the MCP tunnel releases page, which is also where the digests come from.